So that a shared TRES Finance ledger link to spam transactions is self-contained, filtering on the spam activity tag is accompanied by a second parameter. Any URL whose `activities` value contains `SPAM` also gets the boolean `showSpam=true`:

```
?activities=SPAM&showSpam=true
```

Claude is directed to add this pairing by the validation checklist in tres-ledger-link, the skill in the TRES Finance plugin for Claude Code that builds Transactions-tab URLs.